**Q: Opus 5.5 or Opus 5.6 in the advisor slot: apart from the version number, what decides whether I can use one?**

Executor compatibility won't decide it. In the beta advisor tool, where an executor model consults an advisor model mid-generation, Claude Opus 5.6 (`claude-opus-5-6`) and Claude Opus 5.5 (`claude-opus-5-5`) can advise the same executors.

The deciding factor is Covered Model status. Opus 5.6 is a Covered Model, which means it requires 30-day data retention unless your organization qualifies to use Covered Models with zero data retention. A request naming it as advisor fails if your organization or workspace doesn't meet that. Opus 5.5 isn't a Covered Model, so it is the advisor to pick when the Opus 5.6 requirement is out of reach.